A research editor looks at three pages of valuation text and tables and asks the author which visuals belong there. The question has a set answer when the note is built with the earnings-analysis skill from the earnings-reviewer plugin in Anthropic's financial-services repository. Its template for the DOCX earnings update says that pages 8-10, the Valuation & Estimates pages, embed 1-2 charts.

Chart 9 shows bands for a valuation multiple, either P/E (price to earnings) or EV/EBITDA (enterprise value to EBITDA). Chart 10 is a price target walk, which goes from the old target to the new one. Because the count is 1-2, the author may include one of them or both. They accompany the DCF update, the peer multiple comparison, the price target methodology and the detailed estimates table on those pages.